A page holding only a heading, or only one chart, breaks the layout rules for an equity research initiation report in Anthropic's anthropics/financial-services repository. Such pages count as orphaned sections and are forbidden. The aim is maximum density instead, meaning that each page is filled with information and mixes text, charts and tables. Both rules appear in the critical formatting guidance of the Equity Research Initiation Report Template, which ships with the equity-research plugin's initiating-coverage skill.